**`%pip install anthropic httpx IPython`**

`%pip install anthropic httpx IPython` is the setup command in the Claude Cookbook notebook "Getting started - how to pass images into Claude" (March 3, 2024). It installs three Python packages. `anthropic` is the Anthropic Python SDK, used to call the Claude API. `httpx` downloads images from URLs. `IPython` supplies `IPython.display.Image`, which previews a picture inside the notebook.

```python
%pip install anthropic httpx IPython

from IPython.display import Image
Image(filename="../images/sunset.jpeg")
```